**A test runner can't register after an update**

When a Claude Code self-hosted runner in your test environment stops registering after a version update, and your network uses a company root certificate, suspect that certificate. Have it reissued, then swap out the old copy before the rest of the fleet is updated. The cause is stricter checking of company root certificates in Claude Code v2.1.347. Self-hosted environments, which run cloud sessions on your own infrastructure, are in public beta for Team and Enterprise plans.